**I turned on the advisor tool and kept computing cost from the top-level `usage` fields. Those include everything, don't they?**

They don't in this case. On the Claude API, enabling the advisor tool (a beta feature that lets the executor model consult an advisor model) or compaction causes some tokens to appear only in `usage.iterations`, outside the top-level totals. A calculation based on the totals misses them.

Add up cost over the entries in `usage.iterations` instead. Price `advisor_message` entries at the advisor model's rates: if Claude Sonnet 5.5 is the executor and Claude Opus 5.5 the advisor, those entries use Claude Opus 5.5's prices.